Hundreds of tenants use a property-maintenance portal, and each ticket should be handled by the same assistant setup. An early draft defined the assistant afresh for every ticket, which the developer suspects is wasteful.

An agent in Claude Managed Agents (beta) is a reusable, versioned object, made once during setup rather than in the request path. In the Java SDK, the result of `client.beta().agents().create(...)` exposes `agent.id()` and `agent.version()`. Each ticket's session hands both back through `BetaManagedAgentsAgentParams`:

```java
var session = client.beta().sessions().create(SessionCreateParams.builder()
    .agent(BetaManagedAgentsAgentParams.builder()
        .id(agent.id())
        .version(agent.version())
        .build())
    .environmentId(environment.id())
    .build());
```

An update that changes the agent creates a new version, and each version is immutable. The session builder also accepts the shorter `.agent(agent.id())`.